**Q: I assumed that quitting `claude agents` always starts a new supervisor if there isn't one. On Linux my background sessions stopped shortly after I exited. Why?**

That assumption held before Claude Code v2.1.295, when the exiting `claude agents` started a new supervisor, the component that restarts background sessions' processes. Version 2.1.295 changed this on macOS and Linux: when `claude agents` exits while no supervisor is running, it doesn't start one on its own.

In that situation, running sessions stop about a minute later unless you open agent view again:

```bash
claude agents
```

Agent view can print a notice about this as it exits, so watch for it. The change applies to exits with no supervisor running. Agent view is in research preview.